**Three cents over the limit: a bug?**

A developer caps a Claude Managed Agents (beta) session at 50 cents and finds 53 cents recorded after it pauses. Nothing has been misbilled. The platform let the last model request start because spending was still under the limit at that moment, and admitted requests are not cut short. The overshoot shows up as a `list_cost` of `"53"` against a `max_list_cost` of `"50"`, which is how session budgets are meant to behave.